A robotics graduate student adapting Anthropic's browser automation example wants to know what screen size it assumes and whether its way of lining up click positions is the advised one. The browser-use-demo in the anthropics/claude-quickstarts repository addresses both points in a comment added on 1/18/26 to the `options` property in `browser_use_demo/tools/browser.py`.

The comment explains that this implementation uses fixed 1920x1080 dimensions with empirical coordinate correction. It then directs users to the "Handle coordinate scaling" section in the computer use documentation for the recommended approach, which is client-side downscaling. The demo's method and the recommended method therefore differ. The changelog records the 1/18/26 entry as a clarifying comment only, so the student should read "Handle coordinate scaling" when deciding how to treat coordinates in her own project.